Genealogy hobbyists return to the same research thread over many weeks in an app built on `claude-fable-5-2`. The developer fixed a bug that edited earlier messages, sent `"drop_block"` once to each broken thread, and saw them recover. The next day, reopened threads again fail with "bound to a different conversation".

The Claude API doesn't store `thinking.block_binding.prefix_mismatch_behavior` between requests. The value `"drop_block"`, which makes the API discard thinking blocks whose earlier content changed, counts only for the request that carries it. It has to go on every later request in the affected conversation, together with the beta header `anthropic-beta: thinking-binding-controls-2026-08-01`.

Fixing the bug also didn't repair saved threads, which still hold the edit. The app should save the setting with each affected thread and apply it on resume. Once the invalid thinking blocks are out of a thread's history, the setting can be left off.